**Q: Anthropic extended our deadline on one model, so I figured our whole traffic split could wait until then. Right?**

A: The later date applies only to that specific model. When your end customers apply to Anthropic for zero data retention (ZDR) on Covered Models, you split traffic between a ZDR workspace for approved customers and a 30-day-retention workspace for the rest. For the model with the later date, you separate its traffic by that date. If you want that model with ZDR before the date, accept the Platform Zero Data Retention terms in the Verification Portal. Any other models that the terms cover get no extension: separate their traffic before you accept, because acceptance turns on ZDR access in every workspace without 30-day retention, including the Default Workspace.